Once an end user re-authorizes an MCP server, the new tokens can overwrite the old ones on the credential already stored in their Claude Managed Agents vault (beta). The `auth` payload names the type `mcp_oauth`, supplies `access_token` and `expires_at`, and nests the refresh token inside `refresh`. Besides secrets, the editable items are `display_name` and, for environment variable credentials only, `injection_location`. In Python, the call for all of these is `client.beta.vaults.credentials.update`.

```python
new_auth = {
    "type": "mcp_oauth",
    "access_token": "xoxp-new-...",
    "expires_at": "2099-12-31T23:59:59Z",
    "refresh": {"refresh_token": "xoxe-1-new-..."},
}
client.beta.vaults.credentials.update(
    credential.id, vault_id=vault.id, auth=new_auth
)
```